A ticket titled "request new credentials" sits in the backlog of a telecom company's records service. The service already reads employees' Claude chats and projects, and its developer assumes that adding Cowork and Claude Code conversations means waiting for an administrator to issue something new. The ticket can be closed. On Claude Platform, the Compliance API session endpoints require a Compliance Access Key with the `read:compliance_user_data` scope, which is the same key and scope that the chat, file, and project endpoints use. No new key, scope, setting, or client update is needed. The service sends its existing key to `/v1/compliance/apps/sessions/local` and `/v1/compliance/apps/sessions/remote` to list sessions, each a single conversation with Claude, and to fetch their transcripts. The endpoints are available only to Claude Enterprise organizations.